**Converting tokens to words and characters for current Claude models**

*I store documents by character count. How many characters or words fit in a 1M token window? New to this, so a ballpark is fine.*

For the current Claude tokenizer, which was introduced with Claude Opus 4.7 and is also used by Claude Haiku 5.5, 1M tokens comes to roughly 2.5M Unicode characters. Measured in words, that is roughly 555k.

Watch out for older estimates. Models that came before this tokenizer fit about 750k words into 1M tokens, so a conversion borrowed from them overstates how much text a current model's 1M token window holds. A 600k-word collection, for example, is under the old estimate but over the current one. All of these numbers are approximations.